A procurement-software company is ending the arrangement under which one manufacturer's prompts go unstored, though the manufacturer will keep using the product. The engineer holding the ticket intends to change the routing tonight and let the account manager send a note next week.

Claude Platform calls for the opposite order. The manufacturer is an end customer that applied to Anthropic and was approved for zero data retention (ZDR) on Covered Models, and its requests currently pass through the vendor's Claude API workspace with ZDR. The vendor also has a second workspace with 30-day retention for all other end customers.

Stopping ZDR for an end customer takes two steps in sequence. The vendor tells the end customer first. After that, it moves the customer's requests to the workspace with 30-day retention. The engineer should hold the routing change until the manufacturer has been informed.